An inventory tool for bicycle shops streams a JSON stock export from disk into `client.files.upload()`. The developer notices that the upload goes out labeled as generic binary data, although the file name ends in `.json`.

The cause is how the Anthropic TypeScript SDK (`@anthropic-ai/sdk`) picks a content type. A `File` or `Response` passed directly keeps the type it already has. An upload with no type, such as a stream, is sent as `application/octet-stream`. To pick the type yourself, set `type` in the SDK's `toFile()` helper or in `new File()`:

```typescript
import fs from "node:fs";
import Anthropic, { toFile } from "@anthropic-ai/sdk";

const client = new Anthropic();

await client.files.upload({
  file: await toFile(fs.createReadStream("/path/to/file"), undefined, {
    type: "application/json"
  })
});

await client.files.upload({
  file: new File(["my bytes"], "file.txt", { type: "text/plain" })
});
```

The first call labels the stock export as JSON, and the second labels an in-memory note as plain text.